**Q: Postdoc here, using AI in my research. What does Anthropic's campus program offer at my level?**

The PhD and postdoc track of Anthropic's Claude campus program is for PhD students and postdoctoral researchers who use AI to advance research. Those selected lead Claude Science workshops for fellow researchers. In that role you lead a community of AI-native PhD scientists and postdocs on your campus, organize Claude for Science workshops, and join speaker events with Anthropic's math and science teams. You also get to engage with Anthropic scientists on workshops and research, and you build expertise on how AI is changing science fields. The PhD program may select from a smaller pool of schools during the initial pilot period.